**Our CI job will run `ant apply` on a fresh checkout. How will it know that my laptop already created these agents?**

It learns that from `claude-lock.json`, the lockfile, so the file has to be in the repository. The first run of `ant apply` (`ant` CLI 1.30.0 or later) writes it, recording the ID of the Claude API resource that each file created and the organization and workspace they live in. Later runs, on your machine or in CI, use it to find those resources instead of creating them again.

Location matters: the lockfile is written in the directory you run the command from. Run the first `ant apply` from the repository root, then commit `claude-lock.json` together with your resource files.